Stacking narrow interest filters is the targeting change that the Change Playbook of the ad-manager skill, in Anthropic's small-business plugin, marks as not worth doing. Layering several interest filters by hand shrinks the audience, and the playbook says small audiences cost more per result. It also holds that the ad platform's own targeting usually beats hand-built layers.